**Q: I've heard that including women and minorities is just a suggestion in the NIH/FDA template that ships with the clinical-trial-protocol skill. True?**

No, the template states it as a requirement. Section 5.1 (Inclusion Criteria) of the NIH/FDA protocol template, bundled with the clinical-trial-protocol skill in Anthropic's anthropics/healthcare repository, says: "Women and members of minority groups must be included in accordance with the NIH Policy on Inclusion of Women and Minorities as Participants In Research Involving Human Subjects." The word is "must," and that NIH policy is the named standard. The template as a whole is a suggested format for NIH-funded Phase 2 and 3 trials under an Investigational New Drug or Investigational Device Exemption application, but this line within it is mandatory in its wording.